The Messages API on Claude Platform puts a developer in direct contact with Claude models, and it suits single-turn responses and cases that need low-level control. Three responsibilities stay with the developer. The tool loop is code the developer writes. The conversation history is state the developer manages. The sandbox is something the developer brings. Claude Managed Agents, the other way to build on the platform, has Anthropic run the tool loop instead.